A data analyst, Olga, counts how many Claude Code cloud sessions her engineering department runs each week. She grouped the OpenTelemetry data on `session.id`, and a developer points out that work from one cloud session, in which he ran `/clear`, shows up under more than one ID.

`session.id` is Claude Code's own session ID, which `/clear` replaces. To tell cloud sessions apart, Olga should group or filter on `ccr.session.id`, not `session.id`.

The `ccr.session.id` attribute is the cloud session identifier, and its value is the session's `CLAUDE_CODE_REMOTE_SESSION_ID`. It appears on sessions that run in a cloud environment, and metrics and events carry it by default. `OTEL_METRICS_INCLUDE_SESSION_ID`, which defaults to true, controls both attributes, so Olga leaves that variable at its default and changes the grouping key in her query.